# How to leave Claude Code running unattended

The steps below rely on features added or changed in Claude Code 2.1.295 (October 8, 2026).

1. **Check the version.** Run `claude --version` and confirm 2.1.295 or later.

2. **Make guard hooks stop the action when they break.** Add `onFailure: "block"` to any command hook or HTTP hook that exists to check an action. With it, three failures block the action instead of letting it through: the hook cannot start, it times out, or it exits with an unexpected code.

3. **Bound the waiting on API errors.** Unattended retry mode, controlled by `CLAUDE_CODE_RETRY_WATCHDOG`, waits out 429 and 529 errors. The release introduced `CLAUDE_CODE_RETRY_WATCHDOG_MAX_WAIT_MS`, an environment variable that limits how long this waiting lasts.

4. **Detach without ending a loop.** Suppose you are attached to a background session, its prompt is idle, and a `/loop` wakeup is pending. Since this release Ctrl+C leaves that wakeup alone. Press Ctrl+C twice to detach, and the loop carries on. To end the loop, press Esc, because Ctrl+C no longer does that at this prompt.

5. **Let the terminal report progress.** Claude Code gained support for the Program Status Protocol (OSC 7501). A terminal that implements the protocol can display one of three states: Claude Code is working, it is waiting on you, or it is done. The display depends on the terminal, so this step helps only where OSC 7501 is implemented.